**Do I have to write an API client by hand, or can Claude Code produce one from a description?**

It can work from a description. According to Anthropic's article "How to integrate APIs seamlessly" (October 27, 2025), you describe the integration that you want to build, and Claude Code, Anthropic's agentic terminal tool, generates clients with proper error handling and production-ready authentication flows. The article shows how to install the tool:

```
npm install -g @anthropic-ai/claude-code
```

Launch it inside your project:

```
claude
```

One of the article's example prompts for an authentication flow is "Build OAuth2 flow for Google Calendar with automatic token refresh".